Consider hosts A and B serving one Claude Enterprise MCP tunnel on Docker Compose, where A was set up first and B uses A's server certificate. You are listing certificate authority (CA) fingerprints ahead of removing an install. Under B, write every fingerprint that belongs to A, since B depends on A's CA. In this setup A is the first host and B is an added host.